An astronomy club's app publishes a "what to see tonight" note each afternoon. The maintainer updated the agent so that it mentions moon phases, yet three notes later the moon is still missing.

The note comes from a scheduled deployment in Claude Managed Agents (beta header `managed-agents-2026-04-01`), a bundle of agent, environment and cron schedule that creates a session at each firing. A deployment keeps its agent version even when the agent changes, so editing the agent alone alters nothing in the scheduled runs.

To move it forward, update the deployment and pass the same agent ID in `agent`. That moves it to the agent's latest version. A deployment run record shows which version was involved, in this shape:

```json
"agent": { "type": "agent", "id": "agent_01ghi789", "version": 3 }
```

Each later agent edit needs the same deployment update before scheduled runs use it.